Enterprise Frontier Safeguards (EFS) ties a customer's own bucket to a workspace. The platform, a business serving customers with Claude, links the workspace to one customer alone, with that customer's bucket attached along with their key if they have one. All of this applies per customer: the platform sends that customer's traffic through the linked workspace. The customer's team then reviews their Safety Cases, which are readable records in the bucket that show part of the text from the traffic.